**How do I get access to self-hosted Claude Managed Agents?**

Contact your Anthropic account team. That is the route for requesting access to self-hosted Claude Managed Agents.

It's worth checking first whether a Claude Console organization that you belong to has been granted access already. If one has, sign in to the Claude Console at platform.claude.com and switch to that organization. If none of your organizations has access, the request goes to the Anthropic account team.